An IT administrator at a design agency hears that an employee left a laptop on a train. She wants every open Claude login for that person cut off, but the employee is still on staff and should stay on the team.

The Claude API's Sign Out User endpoint does this: it signs a member out of Claude everywhere without removing them from the organization. She sends a POST request whose one path parameter, `user_id` (a string), is the ID of the User:

```
POST /v1/organizations/users/{user_id}/sign_out
```

The endpoint is in beta for Claude Enterprise organizations, so the request must carry the header `anthropic-beta: admin-user-sign-out-2026-10-08`, and her API key needs the `write:members` scope. The employee keeps their role and can sign in again right away from another computer.